`POST https://api.anthropic.com/v1/sessions` is step two of MCP integration in Claude Managed Agents (beta), sent after the agent that declares the MCP server has been created. The body has four fields: `agent`, `environment_id`, `async_tools` and `vault_ids`, the last naming the vault with the server's credentials. Neither the server's URL nor its name is repeated here.

```bash
curl -X POST https://api.anthropic.com/v1/sessions \
  -H "Content-Type: application/json" \
  -H "x-api-key: $ANTHROPIC_API_KEY" \
  -H "anthropic-version: 2026-10-21" \
  -H "anthropic-beta: managed-agents-2026-04-01" \
  -d '{
    "agent": "agent_abc123",
    "environment_id": "env_abc123",
    "async_tools": { "type": "enabled" },
    "vault_ids": ["vlt_abc123"]
  }'
```